The Zscaler plugin for Claude, which manages the Zscaler cloud security platform, has three kinds of components. One is the Zscaler MCP Server, which runs on the user's own computer. The others are skills, such as `easm-review-attack-surface` and `zcc-generate-logout-otp`, and slash commands, such as `/audit-ssl` and `/check-access`, each aimed at a specific task in a Zscaler product.